**Q: Did newer Opus versions change what Gradial could automate, or only how quickly?**

They changed what could be automated, according to Gradial CEO Doug Tallmadge. As Claude's reasoning improved with Opus 4.6 and Opus 4.7, he said, "Workloads that weren't feasible previously became possible." He added: "The better the model's reasoning, the more complex the tasks we can automate." Anthropic's case study of the marketing platform says the complexity ceiling rose. Enterprise environments with hundreds of component types, conditional brand rules across business units, and highly custom CMS (content management system) architectures had previously required heavy manual support, and they came within reach of agentic automation.